**Our Claude API app rewrites the system prompt every turn to add fresh context. Thinking blocks from earlier turns should survive that, right? We never touch the blocks themselves.**

Leaving the blocks alone is not enough. With preserved thinking on the Claude API, a `thinking` block remains valid only as long as everything ahead of it is the same as before. Three things count: the `system` prompt, the `tools`, and the messages that come before the block. If your code changes any one of them, the block is invalidated even though its own content is untouched. A system prompt rewritten on each turn is exactly that kind of edit. The `claude-api` Agent Skill in Claude Code can track such edits down through its `/claude-api preserved-thinking-migration` subcommand.